`generate-account-plan`, the account-planning command of the partner-built Common Room plugin, sets an order of evidence for classifying a contact as Champion, Economic Buyer, Influencer, End User or Unknown. Claude uses Spark persona data if it is available; Spark is one of the plugin's research sources. If Spark is unavailable, Claude infers the role from engagement patterns and activity recency. If no activity data exists either, the contact is classified as Unknown.